**How programmatic tool calling saves tokens (Claude API)**

Programmatic tool calling, which needs the code execution tool at version `code_execution_20260120` or later, has Claude write code that calls tools inside a container. It lowers token consumption in three ways. Tool results stay out of Claude's context, and only the final code output enters it. Filtering, aggregation and other transformations take place in code, where they consume no model tokens. Several tool calls share one code execution, which has less overhead than separate model turns. As an example, calling 10 tools directly takes roughly 10 times the tokens of calling them programmatically and returning a summary.